**Can I build the `page` value myself for group lists?**

*To skip ahead in our Claude Enterprise groups, I'd like to increment `page` or decode the token the Admin API returns. Doable?*

Don't do either. Group and custom-role lists in the Admin API use an opaque cursor, a value you hand back without interpreting it. Take `next_page` from one response and send it unchanged as the `page` parameter on the next request:

```
GET /v1/organizations/rbac_groups
GET /v1/organizations/rbac_groups?page={next_page}
```

When `next_page` is `null`, you have reached the end. The same loop applies to `/v1/organizations/rbac_roles`. Member and invite lists are the ones that page by ID, using `before_id` or `after_id`.